**Q: I figured every Claude Code tool works the same no matter the provider. Since we moved to Amazon Bedrock, though, I can't get it to search the web. Is there a flag I forgot?**

That assumption doesn't hold here: Claude Code's WebSearch tool is not available on Amazon Bedrock. Once you enable Bedrock with `CLAUDE_CODE_USE_BEDROCK=1`, expect WebSearch to be absent, so what you're seeing is the normal behavior of this setup and not a sign of a mistake in your AWS credentials or region. If your team has workflows that rely on the WebSearch tool, plan for them to run without it on Bedrock.